**Q: I'm new to Zoom's APIs. I assume one general calendar scope covers everything in the Zoom Calendar API, so I can request that and start coding. Right?**

No, that assumption is unsafe. The Calendar reference in the partner-built Zoom plugin (in the anthropics/knowledge-work-plugins repository) notes that scope names in the Zoom Calendar API are defined per operation and frequently use granular scope names. Its endpoint tables list methods, paths, summaries and operation IDs, but not scopes. The advice it gives is to check the Zoom API Hub page for each operation and take the exact scopes from there before implementation. If your app both lists events (`Listevent`) and queries free/busy data (`Queryfreebusy`), look up the two operations separately.